A plugin that alters the behavior of Claude Code and puts its own UI on screen, for instance a line above the prompt or a pane containing buttons, has a specific name in Anthropic's anthropics/claude-code-playground repository on GitHub. There it is called a mod. The defining part of a mod is that the plugin comes with a hooks module, and the repository collects its mods under `claude-code/mods/`.